**When a longer drain window doesn't help the Claude apps gateway**

Setting a large `CLAUDE_GATEWAY_DRAIN_TIMEOUT_MS` does not guarantee that open streams get that much time when a Claude apps gateway replica stops, because the hosting platform can impose its own ceiling. Ten seconds after `SIGTERM` is the limit on Cloud Run, which stops the instance then, even with the default 25-second drain window. A ceiling of 120 seconds applies to the `stopTimeout` grace period on Amazon ECS on Fargate.